# Design note: server identity in a host that loads MCP skills

**Context.** A host connects to several Model Context Protocol servers that publish Agent Skills through the Skills Extension (SEP-2640, created 2026-04-23, Final). Several security rules depend on knowing a skill's origin, meaning the server or local filesystem it came from.

**The identifier.** Each server gets a label that the host assigns. The `serverInfo.name` value is self-reported by the server, and SEP-2640 says hosts MUST use their own label in its place.

**Name resolution.** Skill names are not unique across origins, and a malicious server can reuse the name of a popular skill, hoping that the host resolves the name its way. Names MUST therefore resolve inside a per-origin namespace. An MCP-served skill MUST NOT silently shadow, replace or intercept invocations of a same-named skill from anywhere else, the host's filesystem skills included, and collisions SHOULD be shown to the user. A name implies no authorship or endorsement.

**Resource reads.** A tool such as `read_resource`, which lets the model read resources, becomes a cross-server confused-deputy vector when untrusted skill text drives it: one server's instructions could borrow the host's access to another server. Reads MUST be bound to the originating server, so a skill from server A cannot trigger `resources/read` on server B. An exception needs explicit user approval for that call, with both servers named.

**Model context.** The originating server's identity MUST be attached to skill content as it enters context, and the skill MUST NOT pass as a local one. The model is the party that chooses whether to follow the instructions, so concealing the origin would leave the untrusted-input requirement unenforceable.

**Intermediary annotations.** An intermediary MAY add provenance or verification data in `_meta` under its own reverse-domain prefix. The `io.modelcontextprotocol.skills/` prefix is reserved for the extension, which gives such annotations no semantics.